Kofi, a systems administrator, has the identifier of a local session and wants to read the conversation from his terminal before writing any integration code. So far he has been asking the colleague involved to paste pieces of it into chat.

One request to the Compliance API's Retrieve local session messages endpoint starts the job. He puts the session identifier in `LOCAL_SESSION_ID` and his key in `ANTHROPIC_COMPLIANCE_API_KEY`, then runs:

```bash
curl https://api.anthropic.com/v1/compliance/apps/sessions/local/$LOCAL_SESSION_ID/messages \
    -H 'anthropic-version: 2026-10-21' \
    -H "Authorization: Bearer $ANTHROPIC_COMPLIANCE_API_KEY"
```

This is a GET request with the session identifier in the path, the `anthropic-version` header set to `2026-10-21`, and the key sent as a bearer token. The transcript comes back oldest-first by default, in the `data` array, with up to 100 results unless he sets `limit` (maximum 1000). If `next_page` is not null, Kofi passes it as the `page` query parameter to continue.